**Say I use the Claude API to pull down the zip for a Plugin that lives in one of our members' personal plugin marketplaces. Could that download show up in a record anywhere?**

It can. With the Download Plugin Version Archive endpoint, downloads of Plugins from members' personal plugin marketplaces can be recorded on the Compliance API activity feed. This is the call in question, from the Claude API's organization endpoints:

```
GET /v1/organizations/plugins/{plugin_id}/versions/{version}/content
```

It downloads one Plugin version's `.zip` archive exactly as stored. Anthropic's API documentation says these downloads "can be recorded" and attaches that statement to Plugins from members' personal plugin marketplaces, which is the case you describe. The place such a record would appear is the activity feed of the Compliance API.